No new key is needed to look up Cowork and Claude Code sessions on users' machines: the Compliance Access Key that an organization already holds is the one used. With it, a team can pull a single session's transcript, retrieve that session's metadata, or get an organization-wide list of sessions. These operations, in beta for Enterprise organizations as of August 11, 2026, belong to Anthropic's Compliance API.